`computer_toolset_20260801` and preserved thinking are two breaking changes that agent code meets when it moves from Claude Haiku 4.5 to Claude Haiku 5.5. The first is a toolset, which Claude Haiku 5.5 requires for computer use on the Claude API and on Google Cloud. The second concerns conversation history: when an application edits earlier turns, the thinking blocks that it replays to Claude Haiku 5.5 become invalid.